**Printing Claude's reply as it arrives in Python**

To display text from Claude Opus 5.6 (`claude-opus-5-6`) incrementally, a Python program loops over text fragments and prints each with `end=""` and `flush=True`, so that the pieces join up and appear right away.

```python
import anthropic

client = anthropic.Anthropic()

with client.messages.stream(
    max_tokens=1024,
    messages=[{"role": "user", "content": "Hello"}],
    model="claude-opus-5-6",
) as stream:
    for text in stream.text_stream:
        print(text, end="", flush=True)
```

The Anthropic Python SDK supplies those fragments through `text_stream`, an iterator on the stream opened by the `client.messages.stream()` context manager.